# Decision Guide: What Data Belongs in a Managed Agents Session?

Claude Managed Agents is in beta (header `managed-agents-2026-04-01`) on the Claude API, Amazon Bedrock, Claude Platform on AWS, and Claude Models on Google Cloud (Anthropic managed). These questions help decide what to give an agent.

**Must the data never leave the sandbox?**
Keep it out. The sandbox is where `bash` and the file tools run, and the security settings around it lower risk but leave some in place. An agent that is allowed to read something can repeat it in its reply or in tool output.

**Is the feature covered by zero data retention (ZDR)?**
Managed Agents is not eligible for ZDR, with one exception: self-hosted Managed Agents under Legacy ZDR. Sessions are stateful resources, and their transcripts persist until you delete them.

**Where does the conversation end up, and what limits it?**
Session history sits on Anthropic's servers until the session is deleted. Three things limit it: the API keys for the workspace, the Developer and Admin roles in the Claude Console, and session deletion. Look at who holds those keys and roles, and delete a session when its history should no longer be kept.

**Should one session see what another wrote?**
In a cloud environment, filesystem state is not shared between sessions. A memory store is different: every session that attaches the same memory store shares it.

| Where the data is | What happens to it |
| --- | --- |
| Readable in the sandbox | It can appear in replies or tool output |
| In a cloud session's filesystem | Other sessions do not share it |
| In a memory store | Sessions that attach that store share it |
| In session history | It persists until you delete the session |